When a phase name in a Claude Managed Agents workflow run looks chopped off, the 64-character limit on names is a likely reason. That cut applies to the event a client reads to learn what a run and its phases are called and how they are described. In the dynamic workflows feature of the Managed Agents beta, where an agent writes a workflow and runs it in phases, that event is `workflow_run.created`.